A product manager for developer tools, Amara, has connected several outside services to Claude Code and wants to know how much of the tool activity involves them. Her spreadsheet currently sorts calls by guessing from tool names.

Claude Code's OpenTelemetry event `claude_code.tool_decision`, logged when a tool permission decision is made, already labels where each tool comes from. Its `tool_source` attribute is always present and takes one of three values:

- `"builtin"`: the CLI's own tools.
- `"mcp"`: MCP servers generally.
- `"sdk_host_builtin_mcp"`: a server that Claude Desktop provides in-process, including connectors and servers a user added in the app, in a session that Claude Desktop owns.

The set is closed and written by the CLI, so Amara can group by `tool_source` with three fixed buckets. To count all MCP-served tools, she adds the last two together.